Facing more than eighty event handlers on his first day with a video library, a junior developer named Arun asks which ones deserve real code first.

The Zoom plugin in the anthropics/knowledge-work-plugins repository has a delegate methods reference for the Zoom Video SDK for Windows. It covers `IZoomVideoSDKDelegate`, the SDK's callback interface, and lists ten callbacks as the most important:

- `onSessionJoin`: start audio/video, subscribe to self
- `onSessionLeave`: clean up resources
- `onError`: handle errors
- `onUserJoin`: track new users, without subscribing to video
- `onUserLeave`: clean up user resources
- `onUserVideoStatusChanged`: subscribe to video
- `onUserAudioStatusChanged`: track mute/unmute
- `onChatNewMessageNotify`: handle chat messages
- `onUserShareStatusChanged`: subscribe to screen share
- `onVideoCanvasSubscribeFail`: handle subscription failures

Arun fills in these ten first. The remaining methods cannot be dropped, since all 80+ must be implemented, but their bodies may stay empty.